**Q: Our Claude Code job ran in auto mode and the classifier flagged nothing. Can we skip the review?**

You can't. The auto mode classifier in Claude Code is the check that reviews most actions for danger, and flagging dangerous actions is all it does. It never judges whether the code is actually correct. A run can finish without a single flag and still contain wrong code.

Auto mode therefore leaves your verification bar exactly where it was. Set that bar by how unsupervised the run was. A short session that you watched needs a quick glance. An unattended run, or a continuous integration job with nobody in the loop, needs a real check of the diff and the tests, whatever the classifier did or didn't flag.